**What the TypeScript client does when credentials are missing**

On 2026-12-03, release 1.17.0 of the Anthropic TypeScript SDK added a beta analytics listing for projects in the new projects experience and an API error code named `organization_url_fetch_disabled`. It also changed how the client handles the case where no credentials can be found. In that situation the client throws an error, and the one to handle is `CredentialsError`.